# Code review: a bash script that enables a federation rule (Claude API)

The submitted script calls the Add Federation Rule Workspace endpoint and saves the response:

```bash
curl https://api.anthropic.com/v1/organizations/federation_rules/$FEDERATION_RULE_ID/workspaces \
    -H 'Content-Type: application/json' \
    -H 'anthropic-version: 2026-10-21' \
    -H "Authorization: Bearer $ANTHROPIC_API_KEY" \
    -d '{
          "workspace_id": "wrkspc_01AbCdEfGhJkLmNpQrStUvWx"
        }' > enablement.json
```

The author plans to store an Admin API key in `ANTHROPIC_API_KEY`, to skip the call whenever a marker file shows that it ran before, and to print `workspace_name` from `enablement.json` as confirmation.

**Request shape: approved.** The rule ID sits in the path as `federation_rule_id`, and the workspace's tagged ID is sent as the string `workspace_id` in the body. Keeping `anthropic-version` is fine, although the header is optional here.

**Credential: change required.** Despite its name, the variable must hold an OAuth access token with the `org:admin` scope, because Admin API keys are not accepted by this endpoint. Such a token comes from `ant auth login --scope org:admin` or from a workload identity federation rule.

**Marker file: remove.** Enabling is idempotent. Sending the request for a rule that is already enabled in that workspace returns the existing enablement, so the script can simply run again.

**Confirmation message: change required.** The `workspace_name` field is populated when listing and comes back null from the enable call. Print `workspace_id` and `federation_rule_id` from the returned `FederationRuleWorkspace` object instead.